**Overheard at a desk: two developers fix a support-reply prompt for Claude Opus 5.6**

**Mara:** The drafts that Claude Opus 5.6 writes for our help desk all open with an apology, even when the customer is thanking us.

**Theo:** What examples does the prompt include?

**Mara:** It has two sample replies, and both answer a complaint about late delivery.

**Theo:** That could explain it. Steering with samples is called few-shot or multishot prompting, and its known trap is that Claude can absorb patterns you never intended when the examples are too much alike. Both of yours start with an apology. The set has to vary, and it should cover edge cases.

**Mara:** Would dropping the examples be simpler?

**Theo:** I would keep them. Examples are one of the most dependable ways to control format, tone and structure, and they make results more accurate and more consistent. Aim for 3–5, which is the range that works best.

**Mara:** I don't have time to write three more today.

**Theo:** Claude can do part of that. Hand it your two samples and ask for additional ones based on them. You can also ask it to evaluate the whole set for relevance and diversity.

**Mara:** There's one more line that bothers me. For the phone channel we wrote "NEVER use ellipses" and nothing else.

**Theo:** Give the reason. Say that the response will be read aloud by a text-to-speech engine, which will not know how to pronounce ellipses. The explanation tells Claude what you are trying to achieve, so the reply is better targeted, and Claude can generalize from it.